Fetching the status of sixty shipments takes many tool calls but no thought between them, so returning to the model after each one wastes time. The Claude API lets the model put all of those calls into one script, with no further sampling until the script has run to its end. That is programmatic tool calling. Expect little benefit for a handful of small calls, because of its fixed overhead, or when the model must read each result to decide on the next call.